Marcus is a paralegal who spends the end of every quarter answering one question from colleagues: has it been signed yet? He also has to make sure each agreement reaches the approvers in the right sequence.

The Commercial Counsel plugin (`commercial-legal`) in Anthropic's claude-for-legal repository covers both tasks once DocuSign is connected. It can track signature status, and it can route envelopes in approver order. The DocuSign connector ships with the plugin and is configured in `.mcp.json`, where its role is signature status and envelope tracking.

Both abilities depend on the connection being in place. Marcus should also expect a confirmation step, because the plugin gates consequential actions such as filing, sending and executing behind explicit confirmation.